**Our team is spread across continents. Is the 9 in Field monitor's cron line UTC? I want to tell people when the digest job starts.**

It isn't UTC. The Field monitor deployment for Claude Managed Agents names its time zone explicitly:

```yaml
schedule:
  type: cron
  expression: "0 9 * * 1"
  timezone: America/Los_Angeles
```

With `type: cron`, the `expression` field holds the timing. In `"0 9 * * 1"`, the first two fields give minute 0 of hour 9, and the final `1` selects Monday. Combined with `timezone: America/Los_Angeles`, the agent runs once a week, on Mondays at 9:00 Los Angeles time. Colleagues elsewhere should convert from that zone to find their local start time.